Amara makes candles and is writing her first image request by hand. She has a friend's selfie and wants a candle added, but she isn't sure how to open the sentence so the model leaves the rest alone.

The verb library in the QuickDesign skill's avatar reference, found in the quickdesign plugin of anthropics/claude-plugins-community, lists edit-style triggers as the default for avatar edits. An avatar is the supplied photo of a person, referred to as `@Image1`:

```
Edit @Image1 to add...
Modify @Image1 by adding...
Take @Image1 as-is and only change...
Preserve every pixel of @Image1 except for...
Keep @Image1 unchanged. Add...
Same exact image as @Image1, but with...
```

According to the reference, edit-style prompts nudge `nano-banana-2` toward changing only the requested region, which keeps the photo's lighting, grain and color cast. Amara can pick any of the six and finish it by describing the candle.